For builders, meaning companies that put AI into their products, the ai-governance-legal cold-start interview in Anthropic's claude-for-legal repository supplies three scenario prompts. In the first, a PM wants to add an AI feature that surfaces personalized content recommendations based on user behavior. In the second, a product team wants AI to score leads and prioritize sales outreach. The third reads: "A feature uses AI to make automated decisions without human review in the loop. What triggers a review requirement?"